**`client.beta.organization.federation.issuers` (Anthropic Python SDK, beta)**

`client.beta.organization.federation.issuers` manages federation issuers under /v1/organizations/federation_issuers. `create(**params)` is a POST and `list(**params)` is a GET on that path. `retrieve(federation_issuer_id)` is a GET and `update(federation_issuer_id, **params)` is a POST on /v1/organizations/federation_issuers/{federation_issuer_id}. `list` returns `SyncPageCursor[BetaFederationIssuer]`, while `create`, `retrieve` and `update` each return one `BetaFederationIssuer`. The resource is part of the `beta` namespace.

```python
# client is an Anthropic Python SDK client; params holds the request parameters
issuer = client.beta.organization.federation.issuers.create(**params)
issuer = client.beta.organization.federation.issuers.retrieve(federation_issuer_id)
issuer = client.beta.organization.federation.issuers.update(federation_issuer_id, **params)
page = client.beta.organization.federation.issuers.list(**params)
```